The owner of a meal-kit subscription types one line: she wants a campaign. She hasn't said whom it is for, what it should achieve, or when it runs. The campaign-plan skill in Anthropic's Marketing plugin tells Claude to gather certain inputs and to ask before proceeding if they are missing.

The first is the campaign goal, such as driving signups, increasing awareness, launching a product, generating leads, or re-engaging churned users. The second is the target audience, described by demographics, roles, industries, pain points, or buying stage. The third is the timeline: the duration plus fixed dates like a launch date, event date, or seasonal deadline.

She can add optional context too: the product or service, key differentiators, previous campaign performance, brand guidelines, and geographic focus. In her case, saying "win back lapsed subscribers before the holiday season" would supply much of the goal and timing.